**The "Custom" label and Connectors Directory branding**

The "Custom" label usually marks a custom connector, Claude's link to a remote MCP (Model Context Protocol) server, in a Team or Enterprise member's connectors list. It is replaced when the connector's URL is on a domain that matches a listing in the Connectors Directory, such as a Workato workspace URL. The connector then shows that service's name and branding. It remains your own connector, connects to the exact URL your owner entered, and uses your server's tools, so there is no need to remove it or add it again.